A technical writer wants every API report her team produces to follow one house layout. The layout lives in her Claude Code plugin, while the file being described changes each time someone runs the command.

File references with `@` handle both. The plugin-dev command-development reference in anthropics/claude-plugins-official shows this command:

```markdown
---
description: Generate report from template
---

Use this template: @${CLAUDE_PLUGIN_ROOT}/templates/api-report.md

Generate a report for @$1 following the template format.
```

The first reference loads the bundled template, since `${CLAUDE_PLUGIN_ROOT}` resolves to the absolute path of the plugin directory. The second, `@$1`, points to whatever file the user passes as the first argument, and the template is applied to it.

Bundled configuration loads the same way. The reference's deployment example uses `@${CLAUDE_PLUGIN_ROOT}/config/deploy-config.json` to bring in settings stored with the plugin.